The smb-onboard skill in Anthropic's Small Business plugin applies brand colors and fonts found on an owner's website only on a yes. Claude is told to show these findings in the same message as the business summary, and to wire them into the welcome artifact's tokens (`shared/artifact-style.md`) only if the owner confirms. The brand colors feed the welcome artifact and every artifact that comes after it.